**Allow for this task** is an approval choice in Claude Desktop on third-party (3P) that stops repeat prompts in a task when Claude creates, saves, or uploads files to designs and decks. From version 20.10192.0, the choice for saves also covers files in folders connected to the task, if Claude can read the file there without asking. From 20.12914.0, the choice for uploads covers those folders too, and both choices cover attached files. Claude still asks about connected-folder files named like password or key files, about attached files with some such names, such as `.env`, and while a hook could run when Claude reads a file.